**Q: In the Claude Agent SDK email agent demo, can I count on the meeting extractor always returning a date, a time and attendees? I want to read `details.date` straight away.**

You can't count on it. The Meeting Request Extractor, a TypeScript listener that asks Claude for structured output through `context.callAgent`, lists only `isMeetingRequest` as required in its JSON Schema:

```typescript
schema: {
  type: "object",
  properties: {
    isMeetingRequest: { type: "boolean" },
    title: { type: "string" },
    date: { type: "string" },
    time: { type: "string" },
    duration: { type: "string" },
    location: { type: "string" },
    attendees: { type: "array", items: { type: "string" } },
    agenda: { type: "string" }
  },
  required: ["isMeetingRequest"]
}
```

The six string fields (`title`, `date`, `time`, `duration`, `location`, `agenda`) and the `attendees` string array may all be missing from the result. The matching `MeetingDetails` interface marks them optional with `?`, so check each one before using it.